At a coworking space, members can retire a single integration, such as the room-booking tool, or pause their whole assistant. The developer keeps a local table of active integrations and wonders whether two separate handlers are needed to keep it accurate.

The assistant uses Claude Managed Agents (beta), where each member has a vault containing their credentials. One webhook event, `vault_credential.archived`, covers both paths. It is emitted when a credential is archived directly, and also when a credential is archived because its vault was.

Archiving a vault produces `vault.archived` plus one `vault_credential.archived` for every credential inside it. A member with two stored credentials who pauses everything generates three events: one for the vault and two for the credentials. A handler for the credential-level event can update the table in either case, while `vault.archived` signals that the whole vault was retired.